**Finding the repository, path and branch of a session resource**

Someone checking which repository a Managed Agents session resource points to, where it is mounted and what is checked out reads three fields. In the sample 200 response, the address `"https://github.com/example-org/example-repo"` is in `url`, the path `"/workspace/example-repo"` is in `mount_path`, and the branch named `main` is in `checkout`:

```json
{"name": "main", "type": "branch"}
```

The sample comes from Get Session Resource, a beta endpoint of the Claude API.